**Q: How should my collector interpret a 404 from the Compliance API's Security posture results endpoint?**

Don't assume a single cause. The endpoint returns 404 when the organization's Security posture page in claude.ai has been turned off, and it continues to do so until the page is turned on. Switching to the parent organization's key doesn't help, because that key gets the same 404.

It also returns 404 for Claude Console organizations and for plans other than Claude Enterprise. Finally, some organizations get 404 with the page never turned off and all three availability conditions met: Claude Enterprise, Security posture available to the organization, and the Compliance API enabled on the parent.